**Effort level inheritance for teammates**

Effort level passes from the lead to a teammate by default in Claude Code agent teams, as long as the teammate runs on the lead's model. In split-pane mode, where each teammate has its own pane, this applies from v2.1.186. Earlier versions did not pass the lead's session effort to split-pane teammates. This default doesn't describe teammates on another model. Agent teams are an experimental feature.